Reviewing her nonprofit's infrastructure, Ingrid spots what looks like a contradiction. One telemetry destination is set to export metadata only, yet it still shows a byte limit for prompts and responses. She asks whether the number is a leftover mistake.

According to the reference for the `anthropic_beta_telemetry_destinations` data source in the Anthropic Terraform provider, the combination is expected. A destination whose `traces.content_mode` is `metadata_only` keeps its `max_content_bytes` value, and the limit applies once `content_mode` is `content`.

The attribute `max_content_bytes` is the most bytes of content that one exported span can contain, where content means model prompts and responses, and tool inputs and outputs. Ingrid should therefore read the two attributes together. With `metadata_only`, the number is stored without being applied. With `content`, the API shortens longer content to that size before it delivers the span.